A data-science team's notebook helper runs many shell commands. Approving each one is tedious, letting everything through feels careless, and the team's hand-written list of forbidden commands keeps growing.

The `auto` permission policy in Claude Managed Agents fits this middle ground. The server evaluates each call, considering the tool, its input and the session content so far, and then runs it, denies it or pauses for your approval. Two calls to the same tool can therefore be treated differently.

Neither toolset kind uses `auto` by default: the prebuilt agent toolset defaults to `always_allow` and MCP toolsets (tools from connected MCP servers) to `always_ask`. It must be set explicitly, and it is the recommended policy for the agent toolset:

```json
{
  "type": "agent_toolset_20260401",
  "default_config": { "enabled": true, "permission_policy": { "type": "auto" } }
}
```

Paused calls are answered with a `user.tool_confirmation` event.